**Why some results are empty with `num_turns: 0`**

A run of empty `result` messages showing `num_turns: 0`, followed by one result that is not empty, is expected in the TypeScript Claude Agent SDK when several background tasks have finished and their completions are queued. If three completions are waiting, for example, three results arrive and the first two are empty. The cause is a change made in version 0.3.274, which had queued background-task completions share one model call.